Reviewing an export, a developer at a dental clinic chain notices that the field describing how Claude joins conversations is empty for every Slack workspace. He assumes someone forgot it and tries to fill it in, which returns `400`.

The empty value is correct. In the Claude Tag API (beta, header `experimental-claude-tag-2026-10-21`, Claude Enterprise organizations only), `reply_mode` is stored only by channels, so a workspace's JSON always shows it as `null`. Update Slack Workspace treats it in two ways:

| Sent to a workspace | Result |
| --- | --- |
| `null` | No change |
| Any value other than `null` | `400` |

Echoing an exported `null` back to the workspace is therefore safe. To have Claude answer when someone @-mentions it, he sends `{"type": "mention_only"}` as `reply_mode` to each clinic's channel with Update Slack Channel.